**Q: MCP dynamic registration is deprecated. How long until it's gone?**

It stays for a minimum of twelve months. Dynamic Client Registration, the OAuth mechanism that lets Model Context Protocol (MCP) clients obtain client IDs without user interaction, was deprecated as of protocol version `2026-07-28`. Under MCP's feature lifecycle policy, it remains in the specification for at least twelve months after that revision's release before it becomes eligible for removal.

Twelve months is a lower bound on when removal becomes possible, so it should not be read as a fixed removal date. Dynamic Client Registration remains available for backwards compatibility with authorization servers that lack support for Client ID Metadata Documents, which are what new implementations should use.